**What skill-creator does when reviewing a skill**

The skill-creator skill can review Claude skills as well as create them. Anthropic's Complete Guide to Building Skills for Claude lists three review functions. It flags common issues, namely vague descriptions, missing triggers and structural problems. It identifies potential risks of over-triggering or under-triggering, meaning a skill loading for irrelevant queries or failing to load when it should. Finally, it suggests test cases based on the skill's stated purpose.